**Q: Our front-end developers use Claude Code, and I want it to know our company's fonts and colors when it does web design work. Where should that kind of thing live?**

Write it as a project skill in the repository's `.claude/skills` directory, at the repo root. A skill is a folder with a `SKILL.md` file of instructions that Claude Code loads when a request matches its description. Project skills are where team standards belong, and brand guidelines, preferred fonts and web design colors are exactly that type of standard. Because project skills are committed with the code, each developer who clones the repository gets the brand rules automatically. Individual tastes, like one developer's commit message style, fit better as personal skills in `~/.claude/skills`.